**Annotated log: one grading pass over a price-list CSV**

The events below come from a Claude Managed Agents session that uses an outcome, a beta feature (header `managed-agents-2026-04-01`) in which a grader checks the agent's artifact against a rubric. The client begins by sending this event:

```json
{
  "type": "user.define_outcome",
  "description": "Produce a product price list as a CSV",
  "rubric": { "type": "file", "file_id": "file_01..." },
  "max_iterations": 5
}
```

The platform echoes it back on receipt with a `processed_at` timestamp and an `outcome_id`. When the grader takes up the first version of the file, the stream carries:

```json
{
  "type": "span.outcome_evaluation_start",
  "id": "sevt_01def...",
  "outcome_id": "outc_01a...",
  "iteration": 0,
  "processed_at": "2026-03-25T14:01:45Z"
}
```

`iteration` counts revisions from zero, so `0` marks the first evaluation and `1` would mark the re-check after one revision. While grading continues, `span.outcome_evaluation_ongoing` heartbeats appear. They prove that the grader is busy and reveal none of its reasoning. The pass then closes:

```json
{
  "type": "span.outcome_evaluation_end",
  "id": "sevt_01jkl...",
  "outcome_evaluation_start_id": "sevt_01def...",
  "outcome_id": "outc_01a...",
  "result": "needs_revision",
  "explanation": "The price column contains non-numeric values...",
  "iteration": 0,
  "usage": {
    "input_tokens": 2400,
    "output_tokens": 350,
    "cache_creation_input_tokens": 0,
    "cache_read_input_tokens": 1800
  },
  "processed_at": "2026-03-25T14:03:00Z"
}
```

An end event fires after the grader finishes one iteration, and also when a session is interrupted with an outcome active. Its `result` announces the next step. Here `needs_revision` sends the agent into another iteration cycle, whereas `satisfied` would move the session to `idle`. The remaining three values are `max_iterations_reached`, `failed` and `interrupted`.